**Q: I'm new to Managed Agents on Amazon Bedrock. Looking at a session's history, how do I tell the agent's replies apart from the different kinds of tool calls?**

Check each event's `type` in the response of the beta List Events (Amazon Bedrock) endpoint. Four types cover this:

- `agent.message` is the agent's response in the conversation.
- `agent.tool_use` means the agent invoked a built-in agent tool.
- `agent.mcp_tool_use` means the agent invoked a tool that an MCP (Model Context Protocol) server provides.
- `agent.custom_tool_use` means the agent called a custom tool.

The `types[]` query parameter filters on these same values, and leaving it out returns every event type. This request fetches only the MCP tool calls:

```http
GET /anthropic/v1/sessions/{session_id}/events?types[]=agent.mcp_tool_use
```